A wedding photographer's assistant told a user that some text had appeared in a tool's output, and then waited. The developer traced this to a finished album render, delivered along with a response whose `stop_reason` was `pause_turn` and whose server tool call had no result yet.

The render is an async tool call, and its outcome is a late result: one sent after the call's first result. The Claude Messages API accepts a late result with a paused response, so no error appears. However, Claude might treat it as text in the other tool's output, tell the user, and wait.

The correct order has two steps. First, send the paused response back with no `user` message after it, so that the API runs the unfinished server tool or MCP connector call. Then deliver the render's late result after the next response that isn't paused.